**Q: I assumed customer service and sales were the biggest uses for AI agents. Isn't that where most of the activity is?**

Not in Anthropic's data. In an analysis made earlier in 2026 and cited in its December 14, 2026 article "Don't let infrastructure slow down your agent build," Anthropic examined nearly a million tool calls made by agents on its public API. Almost half of them were for software engineering. Finance, sales and customer service each accounted for only a few percent.

The article presents this distribution as a reflection of its main point, that agent projects are more often blocked on data, access and infrastructure than on the difficulty of building the agent.